**How tags affect the allowed date range of a cost query**

The date-range limits for grouping Claude API cost by claude.ai Project (`claude_project_id`) extend to grouping by tag. In working out those limits, a single apps tag key is treated as Project grouping. Pairing it with a Project tag or a second apps key adds a dimension for the range calculation only, leaving the five-dimension cap untouched. Pairing it with `claude_project_id` requires either daily time buckets or no buckets. The apps tag is written `tags.claude_apps[<key>]` in `group_by[]` on the beta Get Cost By Dimension endpoint, `GET /v1/organizations/analytics/cost`.